**Pairing session: where the memory lives in a Python chat with Claude Opus 5.6**

Two developers are reading this helper for the Anthropic Python SDK.

```python
class ConversationManager:
    def __init__(self, client: anthropic.Anthropic, model: str, system: str = None):
        self.client, self.model, self.system = client, model, system
        self.messages = []

    def send(self, user_message: str, max_tokens: int = 16000) -> str:
        self.messages.append({"role": "user", "content": user_message})
        response = self.client.messages.create(
            model=self.model, max_tokens=max_tokens,
            system=self.system, messages=self.messages,
        )
        reply = next((b.text for b in response.content if b.type == "text"), "")
        self.messages.append({"role": "assistant", "content": reply})
        return reply

conversation = ConversationManager(
    client=anthropic.Anthropic(),
    model="claude-opus-5-6",
    system="You are a helpful assistant.",
)
response1 = conversation.send("My name is Alice.")
response2 = conversation.send("What's my name?")
```

**Junior:** The second call gets "Alice" back. Is there a session somewhere?

**Senior:** Count the list. `self.messages` is empty after construction. The first `send` adds the user turn and then the reply, which makes two entries. The second adds the question and transmits all three, so Claude Opus 5.6 reads the name in the request itself.

**Junior:** What does the constructor need?

**Senior:** An `anthropic.Anthropic` client and a model string. `system` defaults to `None`.

**Junior:** Why the generator expression? I expected the reply to be a string.

**Senior:** `response.content` is made of blocks, each with a `type`. Filtering on `"text"` finds the assistant's words wherever they sit. `next` returns the first match, or `""` if there is none.

**Junior:** And the output limit?

**Senior:** Each request sends `max_tokens`, 16000 by default, together with the model, the system prompt and the full history. Then `send` saves the reply as an `assistant` message and returns it.